To send an email from a Zoom Mail mailbox on the server side, an application makes a POST request whose path contains the mailbox address and ends in `/messages/send`. The endpoint is written as POST `/emails/mailboxes/{email}/messages/send`, and it belongs to the Zoom Mail REST API, which has `https://api.zoom.us/v2/emails` as its base URL. The Zoom plugin for Claude's Zoom Mail reference builds the full address like this:

```javascript
`https://api.zoom.us/v2/emails/mailboxes/${mailbox}/messages/send`
```